Zoom RTMS server URLs contain region codes that identify the server's location. The Zoom plugin's RTMS connection architecture guide in anthropics/knowledge-work-plugins lists five: `sjc` for San Jose, California; `iad` for Washington DC; `sin` for Singapore; `fra` for Frankfurt, Germany; and `syd` for Sydney, Australia. Its example URL is `wss://rtms-sjc1.zoom.us/...`, in which `sjc` points to San Jose.